# Review: a proposed onboarding plan for engineers

**The draft.** Every new engineer on a team that deploys Claude through Amazon Bedrock would take five Claude Academy courses: "Claude Platform 101", "Building with the Claude API", "Claude on Google Cloud", "Claude with Amazon Bedrock" and "Deploying Claude Enterprise with confidence: The five decisions that shape your rollout".

**Comment 1: drop the Google Cloud course.** It covers Anthropic models through Google Cloud's Agent Platform in 66 lessons, 9 quizzes and 8.5 hours. This team runs on AWS, so the match is "Claude with Amazon Bedrock" (65 lessons, 8 quizzes, 8 hours), on integrating and deploying Claude through Bedrock. Tool use, RAG (retrieval-augmented generation) and agents appear in both.

**Comment 2: consider the overlap.** "Building with the Claude API" (67 lessons, 8 quizzes, 9 hours) also teaches tool use, RAG and agents, along with prompting, MCP (Model Context Protocol) and production patterns. Requiring it together with the Bedrock course costs 17 hours. "Claude Platform 101" is much lighter, at 13 lessons, 1 quiz and 1.5 hours, and begins from a first API call.

**Comment 3: reassign the Enterprise course.** Its 14 lessons and 1 quiz (2.5 hours) walk an organization through Structure & Identity, Access, Governance, Spend and Visibility, and record the results in a rollout plan the organization keeps. That suits whoever makes those Claude Enterprise decisions.

**Comment 4: add one course.** If engineers use Claude Code, include "Introduction to agent skills" (6 lessons, 1 hour). It shows how to teach Claude Code the team's standards once with skills, so that they are applied consistently.